**`meeting_assistant_started` (MeetingAssistantStarted object)**

`meeting_assistant_started` is an activity in the Claude API's compliance feed, `GET /v1/compliance/activities`. It records that the Claude Meetings assistant was started for a meeting on a member's behalf, to join the call as a separate participant and write its notes to a Claude project. The string field `meeting_assistant_id` identifies that specific run of the assistant with a tagged ID, for example "mtas_01HX...".